Copy-pasted API calls clutter a screenwriting tool's Python backend, one for each way of retrying a refusal, and their settings have drifted apart.

For fallback credit (beta), which bills a retry carrying the refusal's token at cache read prices, one helper and a list of `(messages, token)` attempts replace the copies. Every call shares `max_tokens`, top-level `cache_control` and the beta header. The first request goes to `claude-opus-5-5`, and retries go to `claude-opus-4-8`.

```python
def send(model, messages, token=None):
    return client.beta.messages.create(
        model=model,
        max_tokens=1024,
        cache_control={"type": "ephemeral"},
        messages=messages,
        fallback_credit_token=token or anthropic.omit,
        betas=["fallback-credit-2026-07-01"],
    )

response = send("claude-opus-5-5", messages)
# after a refusal, fill attempts with (messages, token) pairs
for index, (retry_messages, retry_token) in enumerate(attempts, start=1):
    try:
        response = send("claude-opus-4-8", retry_messages, retry_token)
        break
    except anthropic.BadRequestError:
        if index == len(attempts):
            raise
```

Success breaks the loop, a 400 error advances it, and the final 400 is re-raised. The attempts are continuation with token, original with token, then original without; omit the last when server tools have run.